**Built-in environments after personal environments are turned off**

Built-in environments are environments that Anthropic manages, distinct from an organization's shared Claude Code cloud environments. They remain in use for some work after a Team or Enterprise Owner turns off personal environments, which are the Anthropic-hosted environments that belong to one person. Three things can still run in a built-in environment instead of a shared one: Code Review, Cowork, and any project that has no environment selected.